**Q: I use a screen reader. Someone said that the Claude Code panel in VS Code got accessibility work across the board, and that it went beyond the chat text. Is that accurate?**

That is accurate. Claude Code 2.1.333 improved screen reader support across the VS Code panel. The changelog lists the parts that were covered: permission cards, session lists, attachments, plugins, the agent map, dialogs and menus.

According to the changelog, those parts now have names, headings and announcements. If you are checking whether your installed extension includes this work, 2.1.333 is the release in which it was listed.